**Troubleshooting: an MCP server, custom agent or skill seems to be missing in Claude Code**

Start by running `claude --version`. The behavior below arrived in Claude Code 2.1.359 on January 5, 2027.

*Symptom: a local MCP server starts slowly and doesn't connect.*
MCP (Model Context Protocol) servers supply tools to Claude Code. Version 2.1.359 raised the time that slow local servers get to connect at startup from 30 seconds to 60. The longer window has exceptions: it doesn't apply if you set `MCP_TIMEOUT`, or if you pass `--mcp-config` in `-p` and SDK runs. Check for both before assuming that the server had a full minute.

*Symptom: a server is connected, but no tools are listed.*
Open `/mcp`. The release improved this command to say when a connected server needs a sign-in before it lists its tools. If that message appears, sign in to the server.

*Symptom: a custom agent fails with an error because its file was skipped.*
Read the whole error. Since 2.1.359 it names the skipped file and gives the reason, which tells you what to open and what to look for.

*Symptom: skill descriptions look cut short on Bedrock, Vertex or Foundry.*
With a long skill list, this is expected. On those three providers, the release changed long lists so that descriptions are shortened to fit. Before the change, descriptions were dropped. A shortened description in a long list therefore reflects the 2.1.359 behavior.